**Diagnosing failed or slow startups in stream-json hosts**

Two startup questions became easier to answer for stream-json hosts in version 0.3.274 of the TypeScript Claude Agent SDK. If a run exits because of a known startup failure, the error result it writes beforehand includes `startup_failure_reason`. If the question is how long each startup phase took, the breakdown that cloud sessions already emitted can be delivered as `startup_timing` on the session's first `system/init` message. A host requests it by setting `CLAUDE_CODE_EMIT_STARTUP_TIMING=1`.